**Q: My Agent SDK commit agent only allows `Bash(git commit *)`. Won't Claude be blocked from looking at the staged diff first? I assumed every git command needs its own entry.**

It won't be blocked. `git diff --staged` is a read-only command, so Claude can run it with no entry in the allowed tools list. That list is the `allowedTools` option in the TypeScript Agent SDK and `allowed_tools` in the Python one.

For an agent that commits staged changes, this entry covers the commit:

```typescript
allowedTools: ["Bash(git commit *)"]
```

The Python equivalent is `allowed_tools=["Bash(git commit *)"]`. Claude can inspect what is staged with `git diff --staged` without you listing it, and the entry above lets it create the commit.